To give a user the "workspace_admin" role in a Workspace that is itself declared as an `anthropic_workspace` resource, a configuration can read the Workspace's ID from that resource instead of typing it as a string. The user is named with a literal ID, which in the Anthropic Terraform provider's documentation is a placeholder starting with `user_`. This pattern is the provider's documented example for the `anthropic_workspace_member` resource.

```terraform
resource "anthropic_workspace_member" "example_workspace_member" {
  workspace_id   = anthropic_workspace.example_workspace.id
  user_id        = "user_01WxYzAbCdEfGhJkMnPqRsTu"
  workspace_role = "workspace_admin"
}
```